A clinical research coordinator uses Claude through his hospital's account. A friend told him that Claude carries details from one conversation to the next, yet he finds himself describing his trial from scratch in every chat and suspects something is broken.

Nothing need be broken. The feature his friend described is Claude's memory, notes that Claude takes and brings into later chats only when memory is turned on. It is on by default on personal plans, but it can be off for a given user, and one possible reason is that the institution has turned it off. He can check by asking Claude to tell him whether its memory is off. With memory unavailable, the alternative is to manage context himself in a folder of files that Claude can open, which he must keep up to date.